A field researcher adds a meeting-recording extension on a laptop that can't reach the internet. The extension starts and lists its tools, yet each tool reports that something is missing.

Minutes Conversation Memory runs entirely on the user's machine, so it needs the Minutes engine installed locally. The extension normally downloads the engine the first time it runs. Until the engine is present, the extension still starts and lists its tools, and each tool says what is missing, which matches what the researcher sees.

Users whose machine cannot reach the internet, or whose platform has no published binary, install the engine themselves from https://useminutes.app. On macOS and Windows they get the free desktop app, which includes the engine and keeps it updated. On Linux they install the CLI from the same page.